Assessments, statistics and operational content are still missing from a draft trial protocol after Claude has written the intervention details. They arrive in the following stage of the workflow, and adding them is what completes the protocol. That later stage is Step 4 of the clinical-trial-protocol skill in Anthropic's anthropics/healthcare GitHub repository, and it comes after Step 3, Intervention Details, which covers only Sections 6-7.